**Why "cells/mL" appears as "(cell/mL)" in ASM output**

An instrument export that reports cell density in "cells/mL" ends up with the unit "(cell/mL)" once it is converted to Allotrope Simple Model (ASM) JSON. The change happens because instruments may use different unit formats, and these are normalized for ASM. Not every unit is altered: a percentage keeps "%" and a wavelength keeps "nm". According to the schema overview in the instrument-data-to-allotrope skill of Anthropic's bio-research plugin, the component that performs this normalization is the allotropy library.